**Decision guide: what should a hillclimb optimize?**

A hillclimb iterates on a Claude-powered app against a fixed eval. Raising the score is only one of its possible purposes, and the loop behaves differently for each, so the goal is settled before anything else. The *headline metric* below is the eval's main quality score.

| Situation | Goal | Treatment of the headline metric |
|---|---|---|
| The eval is new and the score has obvious room | Raise the headline metric (recommended here) | It is the target |
| Requests cost too much | Cut cost per request | Held within noise of baseline |
| Responses are too slow | Cut latency | Held within noise of baseline |
| The app is switching models | Move to the other model | Recovered on that model |

The chosen goal determines three things for the rest of the loop:

1. **Primary target.** The analyzer, which reads transcripts and proposes changes, is pointed at this metric every round.
2. **Stopping condition.** The rule for ending the loop is phrased against this metric.
3. **Guardrails.** All other recorded metrics stop being things to improve. Each becomes a constraint that must not regress outside noise.

Cost and latency goals add a bookkeeping requirement. The loop's state file, `_state.json`, has a `perf_fields` entry, and it must include `cost_usd` for a cost goal or `latency_s` for a latency goal. This holds even if that field was not chosen as a display column when the eval was built, because the goal forces the column.